**Starting in a tab, finishing on desktop, web or mobile**

A task begun in a Chrome tab does not have to be finished there. It can be picked up later in the Claude desktop, web, or mobile app if it was started through the Claude in Chrome side panel. Anthropic announced this continuity as part of making that side panel a Claude Cowork session, whose conversations are saved to the user's history.